# Cache Breakpoint Placement for Computer Use Agents

Prompt caching lets a request reuse a prefix of input that was already processed, and a cache breakpoint marks where such a prefix ends. Anthropic's May 13, 2026 article "Best practices for computer and browser use with Claude," written for the Claude 4.6 family (Opus 4.6, Sonnet 4.6, Haiku 4.5) and Claude Opus 4.7, points out that caching pays off only when breakpoints sit on content that recurs from turn to turn. The Claude API supports four breakpoints in total.

Placing all four on the system prompt and tool definitions wastes them. That stable prefix never invalidates, so a single breakpoint covers it. Anthropic recommends one breakpoint on the system prompt or trailing tool definitions, which rarely change within a session, and up to three on the most recent tool results. Recent history carries the highest invalidation risk, and savings there compound over long sessions. Those three markers advance each turn, and the previous iteration's markers have to be cleared so the total stays within four.

Spreading markers across several recent positions gives what Anthropic calls graceful degradation. An image prune, a compaction or a change to tool definitions can invalidate the newest breakpoint. An earlier one may still hit, so that part of the input is read from cache instead of billed at full input cost.

Compaction, which summarizes the conversation and replaces the history, is one of these invalidating events by design. Anthropic therefore treats it as an occasional step. A cache-aware rolling buffer, which prunes old screenshots in batches, handles token growth from turn to turn, while compaction runs rarely, not every few turns, to reclaim the rest of the context window without losing earlier context.